The **Usage** and **Cost** pages in the Claude Console display usage and cost data for Claude Models on Google Cloud (Anthropic managed), the Anthropic-run Claude API reached through a Google Cloud project. The data can also be queried with the Usage and Cost Analytics API, which is in beta. Among the three predefined IAM roles, only `roles/claude.admin` allows the usage and cost API calls.